**Is it fine to give Claude Sonnet 5 a rough coding request and fill in details as we go?**

*I'm new to building coding agents. My users type something vague, then clarify over five or six messages.*

That pattern tends to cost you. When an ambiguous or underspecified request reaches Claude Sonnet 5 piece by piece across several user turns, token efficiency tends to drop, and sometimes performance drops too. Put three things in the first human turn: the task, the intent behind it, and the relevant constraints. A clear, accurate, well-specified description at the start can help Claude Sonnet 5 work with the most autonomy and intelligence, and it keeps down the extra tokens spent after later user turns. This is especially important if your product limits how often users must step in.